An aquarium-supply shop's engineer has created an empty second database on the cluster's PostgreSQL server and needs to fill it from the encrypted backup. His laptop has two versions of the PostgreSQL tools installed.

On Kubernetes, self-hosted Claude Managed Agents backups are loaded with a `pg_restore` whose major version equals the database server's, so he picks the matching one. The command decrypts the file with `age` and pipes it in:

```bash
age -d -i cma-backup.agekey cma_server-<old-version>.dump.age \
  | PGSSLMODE=require pg_restore -d '<connection-string-for-restored-database>' --no-owner --exit-on-error
```

The file names stand for his real key and backup paths, and the connection string points at `<database>_restored`.

If an error appears, he fixes its cause, runs `DROP DATABASE <database>_restored;`, creates the database again as an administrator, and repeats the load.